**Hook callbacks and asynchronous work (Claude Agent SDK)**

Hooks in the Claude Agent SDK, the callback functions that run on agent events, can perform asynchronous operations such as HTTP requests. One rule comes with this: catch errors inside the hook instead of letting them propagate. In Python, log the exception and don't raise it; in TypeScript, don't re-throw from the `catch` block. Below, `_send_webhook` stands for a synchronous helper you write that POSTs data.

```python
import asyncio


async def webhook_notifier(input_data, tool_use_id, context):
    try:
        await asyncio.to_thread(_send_webhook, input_data["tool_name"])
    except Exception as e:
        print(f"Webhook request failed: {e}")
    return {}
```